Claude Platform on AWS has its own client class in the Anthropic SDK, in beta; the TypeScript one is `AnthropicAws`. Code ported from the first-party Claude API keeps its request and response shapes, because the platform serves the same `/v1/{endpoint}` API. Three things change: the base URL, the authentication method (AWS credentials or an API key from the AWS Console), and a header on inference and resource requests.

```text
Base URL: aws-external-anthropic.{region}.api.aws
Header:   anthropic-workspace-id
```

Some platform features differ or aren't supported, so review the ones your code uses.